**Engineers have plugins enabled on their claude.ai accounts. How do I keep those out of Claude Code?**

Set `syncClaudeAiPlugins` to `false` in Claude Code's managed settings, the settings owned by your platform or IT admin:

```json
{
  "syncClaudeAiPlugins": false
}
```

Claude Code then neither downloads nor loads the plugins enabled for an engineer's claude.ai account.

This key is one of four that control where skills, agents, and plugins come from. `strictKnownMarketplaces` controls which plugins can be installed, `disableSideloadFlags` rejects flags that sideload a plugin, agent, or MCP config for a single run, and `strictPluginOnlyCustomization` blocks skills and agents kept in a home directory or a repo's `.claude/` folder.